The inbox-manager triage rules in Anthropic's Small Business plugin settle two edge cases by looking at action. When a thread holds both a receipt and a question, the question wins, because mail is bucketed by what the owner has to do, not by what the email mostly is. When a newsletter comes from a real person the owner knows, it still goes to "Handled," the bucket for mail such as receipts and notifications, since the relationship does not make it actionable.